**The paused `tool_use` response in programmatic tool calling**

`stop_reason: "tool_use"` with a `container` object is what the Claude API returns when Claude's code calls one of your tools and execution pauses (code execution version `code_execution_20260120` or later). The content has a `server_tool_use` block named `code_execution` with the script in `input.code`, plus a `tool_use` block whose `caller.tool_id` points to that block.

```json
{
  "role": "assistant",
  "content": [
    {
      "type": "server_tool_use",
      "id": "srvtoolu_abc123",
      "name": "code_execution",
      "input": {
        "code": "import json\n\nrows = json.loads(await query_database({'sql': '<sql>'}))"
      }
    },
    {
      "type": "tool_use",
      "id": "toolu_def456",
      "name": "query_database",
      "input": { "sql": "<sql>" },
      "caller": {
        "type": "code_execution_20260120",
        "tool_id": "srvtoolu_abc123"
      }
    }
  ],
  "container": {
    "id": "container_xyz789",
    "expires_at": "2026-01-20T14:30:00Z"
  },
  "stop_reason": "tool_use"
}
```